Kwame leads a support team and wants Claude, in Slack, to work in the ticketing system, including on tasks nobody has just asked for. His first idea is to paste in his own API key.

Claude Tag, which is Claude working in Slack channels on Team and Enterprise plans, has a better fit: access given to Claude itself. After launch, the tool is connected on the Claude Tag admin page at `claude.ai/admin-settings/claude-tag`, using credentials that belong to Claude and not to any person. Claude then works in that tool, and it can also use the tool for work it starts on its own.

This is one of two routes to tools. The other, personal connectors, lets Claude use a member's own claude.ai connectors for that member's requests in a channel.